**Q: I'm reading our Compliance API feed and see `verification_portal_account_linked`. What happened, and what's in `account_id`?**

That activity means an account was linked to your organization in the Verification Portal. It comes from the Compliance API's activity feed, `GET /v1/compliance/activities`, which lists compliance activities for the authenticated tenant.

The `account_id` string names the account that was linked, and it takes one of three forms: an AWS account ID, a Google Cloud project number, or a user profile ID, which looks like `"uprof_01HX..."`. Because the format varies, read the accompanying `account_type` field to learn which kind of identifier you have. The activity also carries an `actor`, plus optional `id`, `created_at`, `organization_id` and `organization_uuid` fields.